# Questions and answers: records, data limits and approvals in Claude Cowork

**Does Claude Cowork activity show up in audit logs?**
No. Neither audit logs nor data exports capture what happens in Cowork. A regulated workflow that requires an audit trail is therefore one of the cases where Cowork is the wrong tool.

**Can an organization retrieve Cowork sessions in any way?**
The Compliance API returns Cowork session transcripts. That access is limited to Claude Enterprise organizations.

**Who sets the limit for highly sensitive personal data?**
The organization's IT team does. Cowork shouldn't be used for highly sensitive personal data that falls outside the boundary IT has explicitly approved.

**Which permission mode suits tasks that contact other people?**
"Ask before acting" is the mode to stay in for anything that sends, posts or shares. A confirmation prompt is the dialog in which the user approves an action, and it exists because the action matters.

**If Cowork shows confirmation prompts, where do mistakes come from?**
Mostly from the moment of approval. The safeguards usually work as designed, and the error happens when a person clicks through a confirmation describing an action that isn't quite the one they had in mind. The remedy is to read each prompt when it appears and to approve it deliberately, checking that the described action matches the intended one.